**`response.stop_reason` and the `calls` check**

`response.stop_reason`, paired with a test for `tool_use` blocks, steers the main loop of Anthropic's Python orchestration mode example for the Claude API. The assistant content is appended first. A `pause_turn` then triggers another request, `tool_use` or `max_tokens` with at least one call proceeds to tool handling, and every other combination returns the joined text blocks. Exhausting `MAX_MAIN_TURNS` iterations yields "(hit the main loop turn limit before finishing)".

```python
if response.stop_reason == "pause_turn":
    continue
calls = any(block.type == "tool_use" for block in response.content)
if response.stop_reason not in ("tool_use", "max_tokens") or not calls:
    text = "".join(block.text for block in response.content if block.type == "text")
    return text
```